Five tool names share the "Role_1" prefix in one real estate plugin that can be added to Claude. They are `Role_1_Distressed_Asset`, `Role_1_GSE_Loan_Watch`, `Role_1_Late_Cycle_Construction`, `Role_1_Low_DSCR_Identifier` and `Role_1_Maturing_Loans_Next_2yr`. The Claude marketplace plugin that lists this set of five, after nineteen other tools, is Yardi Matrix.